A programming instructor is drafting a Claude Code agent that will write unit tests for student exercises, and he wonders what order of work to spell out in its instructions. The plugin-dev plugin in anthropics/claude-plugins-official offers a model. Its AI-Assisted Agent Generation Template includes a sample agent called `test-generator`, whose system prompt (the instructions that form the body of the agent file) lists five steps under "Test Generation Process":

```
1. Read target code
2. Identify testable units (functions, classes, methods)
3. Design test cases (inputs, expected outputs, edge cases)
4. Generate tests following project patterns
5. Add assertions and error cases
```

Reading and identifying come before any test is written, and case design comes before generation. The instructor can copy the numbered list into his own agent file and adjust the wording for his course projects.